A user who wants to choose personally which information Claude has across chats can keep it in a folder of files that Claude is able to open. A user who would rather let Claude judge what deserves saving relies on the other approach, in which Claude takes its own notes and brings them into later conversations. That second approach is Claude's memory, and it operates when memory is turned on.